Priya teaches an evening course on software agents and wants a small, real example of an agent that can answer questions about a code repository. She needs to explain its shape to students in a minute.

The Observability Agent, recipe 02 of the Claude Agent SDK recipes in Anthropic's claude-cookbooks GitHub repository, fits. Its architecture has one entry point: the user talks to the agent. From there the agent has two branches, one to a GitHub MCP Server and one to a set of tools. The architecture file writes those edges in Mermaid, a text notation for diagrams:

```mermaid
graph TD
    User[User] --> Agent[Observability Agent]
    Agent --> GitHub[GitHub MCP Server]

    Agent --> Tools[Tools]
```

Priya can draw exactly these boxes: the user on top, the agent beneath, and the GitHub MCP Server and Tools as the agent's two connections.